An unreadable managed MCP server file does not open Claude Code's tool pool to plugins a person installed. In that state each `mcp__` tool is treated as belonging to the organization, and additions to the pool do not stand. Similarly, the organization's listing is kept in full if policy cannot be read, if a refusal comes from any listing, or if a listing includes a nameless entry. These fallbacks are part of how the built-in sec-default mod answers the `tool.list` event.